Which Claude models can be used with geographic controls over processing and storage? In the Haiku line there is `claude-haiku-5-5`. Sonnet has four: `claude-sonnet-4-6`, `claude-sonnet-5`, `claude-sonnet-5-5` and `claude-sonnet-5-6`. Opus has six: `claude-opus-4-6`, `claude-opus-4-7`, `claude-opus-4-8`, `claude-opus-5`, `claude-opus-5-5` and `claude-opus-5-6`. The list also includes `claude-mythos-preview`, `claude-mythos-5`, `claude-mythos-5-1`, `claude-mythos-5-2`, `claude-fable-5`, `claude-fable-5-1` and `claude-fable-5-2`. These are the supported models for Claude Platform's data residency feature.